**Q: Were GitLab and Midjourney really among the early business customers of Claude? I'd heard they used it for more than code.**

Both points hold, according to Anthropic. Its September 10, 2024 announcement of the Claude Enterprise plan named GitLab and Midjourney as examples of early customers that had used Claude for Work across a variety of tasks and stages of work. Writing code was one of those tasks. The others that Anthropic listed were brainstorming, streamlining internal processes, and creating and translating content. The announcement also carried a quotation from a person at each company: Taylor McCaslin of GitLab and Caleb Kruse of Midjourney.